A university's research computing group runs an LLM gateway for its labs. When the upstream refuses a header value, the gateway answers with a terse `400` reading `invalid beta flag` and nothing more. Some Claude Code users carry on unaffected, while others see the error.

The message names no value, so Claude Code has to guess which `anthropic-beta` value the upstream rejected. If the request carried a value that it guesses at, Claude Code sends the request again without that value. Otherwise, or if the retry fails, the `400` can still reach the developer.

When it does, the fix belongs in the gateway. The administrators should have it name the rejected value in one of two forms: the API's `Unexpected value(s)` sentence listing the value for the `anthropic-beta` header, or `capability_rejected: beta_header:` followed by the value.